Amazon Bedrock has two entry points for setting up zero data retention (ZDR) for end customers, the customers a company serves with Claude. An AWS account that already has ZDR needs no opt-in: the company checks which end customers are eligible, moves all other traffic to an account without ZDR, and continues at **Check the models and set the retention mode**. Every other account begins at **Request access in AWS**, including one already linked in Anthropic's Verification Portal.